March 12, 2026 is the date on which Anthropic said that chat conversations with Claude were getting custom visuals built into the replies themselves. The release was labeled a beta. It covered interactive charts, diagrams and other visualizations that Claude produces in-line, as part of its answer, and it is a feature of the Claude apps.